Three tools that create, six that get, ten that list and five that manage add up to 24, and all of their names start with `ordinal_`. The get group includes `ordinal_get_linkedin_profile` and `ordinal_get_workspace_context`, and `ordinal_list_subscribers` belongs to the list group. Together they form the tool list shown in the Claude marketplace for the Ordinal connector, which lets Claude work inside a user's Ordinal workspace.